**Numbered steps with no introduction, on Claude Sonnet 5.6**

An app wants `claude-sonnet-5-6` to reply with numbered steps and no opening remarks. Prefilling `1.` in a final `assistant` message isn't possible, because this model returns a 400 error for a prefill, and the output isn't JSON that follows a schema. The approach in the Claude Messages API is to spell out the format and request a direct answer as instructions, then verify the returned text in code, since such instructions give no guarantee about the start. Those instructions belong in the system prompt, sent as `system`.